**My understanding is that emergency addresses and locations in Zoom Phone fall under `phone:master` for sub accounts. Can you confirm?**

Confirmed. In the Zoom plugin for Claude (anthropics/knowledge-work-plugins), the classic OAuth scopes reference lists emergency services APIs under `phone:master`, the scope described as "View and manage all sub accounts' Zoom Phone information". An app with it can add, list, update and delete emergency addresses. Emergency service locations are covered by "Batch add emergency service locations" and "Update emergency service location". The scope also includes location lookups, namely "List nomadic emergency services users", "List tracked locations" and "List real time location for IP phones".